A subagent's `autoCompactWindow` in Claude Code can lower the auto-compact window set by `CLAUDE_CODE_AUTO_COMPACT_WINDOW`, starting with version 2.1.312. Before that release, the subagent's value had no effect when the variable set the window. The change works in one direction only, since `autoCompactWindow` still never raises the window that `CLAUDE_CODE_AUTO_COMPACT_WINDOW` sets.